The Chrome DevTools plugin for Claude handles performance work on a live Chrome browser in three ways, according to its Claude marketplace listing. It records performance traces and memory snapshots to diagnose bottlenecks. It runs Lighthouse audits. It also gives what the listing calls "actionable performance insights including CrUX field data". Performance profiling is one of the four areas that its 29 tools span.